**We already run Claude Desktop through the Enterprise Admin Console. A colleague says we can handle the Office add-ins and Claude Code from the same place now. Is that right?**

Your colleague is right, with the caveat that it is a beta. Admins who manage Claude Desktop from the Enterprise Admin Console can now manage more products in that console. The additions are Claude Code and four Microsoft Office integrations: Claude for Excel, Claude for PowerPoint, Claude for Word, and Claude for Outlook. Since your organization already manages Claude Desktop there, you match the group of admins that Anthropic describes for this beta.